**Shouldn't `prefix_mismatch_behavior: "error"` blow up when a Claude Sonnet 5.5 thinking block arrives from the wrong account? Ours passes quietly.**

It shouldn't, because that setting governs history edits, and this is routing between accounts; `prefix_mismatch_behavior` has no effect on it. Claude Sonnet 5.5's `thinking` blocks stay with the account that produced them or one linked to it, and a block sent by any other account is dropped while the request succeeds. Without the preserved-thinking beta header, that drop is silent. Add the header, and the Claude API and Google Cloud Vertex AI report it like this:

```
{"type": "thinking_dropped", "reason": "organization_binding_mismatch", "path": ...}
```

To be alerted, check responses for the `organization_binding_mismatch` reason in your own code.